# Questions and Answers: Windows-Only Audience Features in the Zoom Meeting SDK

These answers draw on the Windows Meeting SDK singleton-hierarchy guide in the Zoom plugin, a partner-built plugin in Anthropic's knowledge-work-plugins repository. Each feature below is listed there as Windows-only, and each is reached by calling a getter on `IMeetingService`, the meeting's root service.

**How does an app reach live streaming?**
It calls `GetMeetingLiveStreamController()`.

**Are webinar Q&A and polling the same controller?**
No. Webinar Q&A comes from `GetMeetingQAController()`, and polling has its own getter, `GetMeetingPollingController()`.

**Which getters cover language and captions?**
There are three. Interpretation uses `GetMeetingInterpretationController()`, sign language uses `GetMeetingSignInterpretationController()`, and closed captions use `GetMeetingClosedCaptionController()`.

**Where are annotations, and do they differ from the whiteboard?**
They are separate features with separate getters. Annotations are reached with `GetAnnotationController()`, while the whiteboard is reached with `GetMeetingWhiteboardController()`.

**What changes for annotations in a Custom UI app?**
The path gains a step. After `GetAnnotationController()`, the app calls `GetCustomizedAnnotationController()` on the annotation controller it received, so the full route is `IMeetingService` → `GetAnnotationController()` → `GetCustomizedAnnotationController()`.

**How are reactions, documents and immersive view found?**
Emoji reactions come from `GetMeetingEmojiReactionController()`. Docs come from `GetMeetingDocsController()`. Immersive view comes from `GetMeetingImmersiveController()`.

**Do any of these start somewhere other than the meeting service?**
None of them do. Streaming, Q&A, polling, the language features, annotations, whiteboard, docs, reactions and immersive view all begin at `IMeetingService`.